Nothing changed on disk. A print shop's Go utility asked Claude to rename a folder of order files, Claude's reply contained a shell command, and the files kept their old names. Web lookups in the same utility had never needed extra code.

The two tools run in different places. Among the Claude API's Anthropic-defined tools, web search and code execution are server-executed. Bash and text editor are client-executed: Claude returns a `tool_use` block, which is a request to run the tool, and the application must handle it locally.

With the Anthropic Go SDK, declaring `anthropic.ToolBash20250124Param{}` or `anthropic.ToolTextEditor20250728Param{}` is therefore half the work. When `resp.StopReason` is `anthropic.StopReasonToolUse`, the utility carries out the call on its own machine, builds a result with `anthropic.NewToolResultBlock(block.ID, result, false)`, and sends it back in a user message.